`budget_tokens` belongs to the older form of the Claude API's `thinking` parameter, `thinking: {type: "enabled", budget_tokens: N}`. Claude Opus 5.5, Claude Opus 5.6 and Claude Sonnet 5.6 do not accept it, and a request to any of them that includes it fails with HTTP 400. The `disabled` setting produces the same 400 error on these three models. The one thinking setting they take is adaptive, which the Anthropic Python SDK expresses like this:

```python
thinking={"type": "adaptive"}
```

Leaving `thinking` out of the request also gives adaptive thinking on all three.